A freelance illustrator who sometimes designs websites for local cafés has no Figma account and no analytics tools. She wonders whether a design add-on for Claude is useless to someone with nothing to connect.

Anthropic's Design plugin, from the knowledge-work-plugins repository, does not require integrations. Every command and skill in it works standalone. For a critique, a handoff spec or an accessibility check she can describe the design or paste a screenshot. For UX copy she describes the context, and for research synthesis she pastes transcripts.

The plugin's README calls the connected mode "supercharged." That mode relies on MCP connectors, which link Claude to tools such as Figma. If she adopted Figma later, its connector would let the plugin pull designs directly.